**The 1-hour prompt cache and warm-cache latency**

The 1-hour prompt cache setting is the longer of the Claude API's two cache durations, the other being 5 minutes. Warm-cache latency is the response time of a request that can read its prefix from the cache. In Anthropic's cache duration measurements, which inserted pauses before turns of a 20-issue triage job, the turn following a pause kept that latency on the 1-hour setting. The result was reported for Claude Sonnet 5 and Claude Opus 5.